**Project instructions in a folder without `CLAUDE.md`**

A project folder that lacks a `CLAUDE.md` file can still give Claude its project instructions in Claude Desktop's Code tab. The release of 2026-09-21, v2.2553.13, introduced a second file name that is read under exactly that condition, although third-party deployments did not have it yet. When the folder contains no `CLAUDE.md`, the file Claude turns to is `AGENTS.md`.